Requesting a model that your account cannot use on Amazon Bedrock can bring back a 403 stating that you don't have access to the model with the specified model ID. The remedy is to open the Amazon Bedrock console and enable the model for both your account and your region. Claude Code gives exactly that instruction in place of its general refresh-and-check advice, inside a message that still begins with `AWS authentication failed`.